"Get to the advisory work sooner" is how one Claude marketplace listing introduces its analysis feature for accountants. The feature lets a firm put a question to Claude about the drivers behind a client's cash or margins and receive a reply drawn directly from that client's QuickBooks books. The listing belongs to the Intuit Accountant Suite connector.